**Does attribution force a change of Bedrock endpoint or API?**

Developers who want Claude requests attributed to end customers can keep either Amazon Bedrock offering. An app that streams through `Converse`, calls `InvokeModel` or uses the Messages API can attach a user profile ID, and those calls are supported on Claude on Amazon Bedrock (`bedrock-runtime`). The other offering, Claude in Amazon Bedrock (`bedrock-mantle`), also works with user profiles. Omit the ID from batch inference jobs and from Claude Opus 4.1 requests.